An outstanding reconciliation difference that is 20 days old needs only monitoring, because anything in the 0-30 day range falls inside the normal processing cycle. At 45 days the response changes: in the 31-60 day range, the item should be investigated by following up on the reason it has failed to clear. Anthropic's finance plugin, in the aging table of its reconciliation skill, calls the first group "Current" and the second group "Aging".